**Q: Surely the launch-your-agent wrap-up finishes with an estimate of what my agent costs per month?**

No. The `wrap-up` skill in anthropics/launch-your-agent tells Claude not to volunteer per-run or per-month spend figures and to answer cost questions only if the founder asks.

That rule is part of a wider set of voice instructions for closing out a Claude Managed Agent build. The tone is celebratory, warm and compact, with tables for anything enumerable. Primitives are called by their real names (Outcome, Session, Deployment, Vault, Memory store), each with a plain gloss on first use. The skill also bars unverified timings.